# Nested objects in Claude structured outputs: Java and PHP side by side

A nested object is a JSON object stored as the value of another object's key. When the Claude Java SDK or the Claude PHP SDK derives a structured outputs schema from a class, nesting comes from a property whose type is another class.

Java gets there through composition, in which a class has fields typed as other classes:

```java
static class A { public String a; }
static class B { public String b; }

static class Composed {
    public A composedA;
    public B composedB;
}
```

The schema for `Composed` produces output shaped like `{"composedA": {"a": "hello"}, "composedB": {"b": "world"}}`.

In PHP, the property's class must implement `StructuredOutputModel` to map to a nested object:

```php
use Anthropic\Lib\Attributes\Constrained;
use Anthropic\Lib\Concerns\StructuredOutputModelTrait;
use Anthropic\Lib\Contracts\StructuredOutputModel;

class Room implements StructuredOutputModel
{
    use StructuredOutputModelTrait;

    public int $floor;
    public bool $hasProjector;
}

class Booking implements StructuredOutputModel
{
    use StructuredOutputModelTrait;

    public string $topic;
    public float $hours;
    public Room $mainRoom;

    #[Constrained(itemClass: Room::class)]
    public array $overflowRooms;
}
```

`$mainRoom` becomes a nested object. The remaining native PHP 8 types translate directly: `$floor` is `"integer"`, `$hasProjector` is `"boolean"`, `$topic` is `"string"`, `$hours` is `"number"`, and `$overflowRooms` is `"array"`.

A PHP list of nested objects takes an extra declaration. The SDK writes an `items` schema for `$overflowRooms` because `itemClass` names a `StructuredOutputModel`, and a `/** @var Room[] */` docblock would do the same job. That is the only situation in which `items` appears: an array of scalars, such as `int[]` or `string[]`, is emitted as a bare `{"type":"array"}`.